**`/keybindings` in Claude Code**

The `/keybindings` command in Claude Code creates or opens the keybindings configuration file, which lives at `~/.claude/keybindings.json`. This file is where keyboard shortcuts are customized. Claude Code detects edits to the file automatically and applies them, so a changed shortcut takes effect without restarting Claude Code.